**Q: Before he used Claude Code, what did Anthropic's Austin Lau do when he needed something technical done?**

He went to other people. Anthropic's January 26, 2026 article on its Growth Marketing team says that for most of his career, Lau, a growth marketer, assumed certain things were out of his reach. Getting a tracking pixel installed meant asking an engineer to install it. Getting a custom workflow built meant filing a ticket with support. Lau had never written a line of code before Claude Code, and when the product first launched he had to Google how to open a terminal. He later used Claude Code to build a Figma plugin and a Google Ads copy workflow.